**A path works for the agent but not for the vault**

A Managed Agents deployment file can point to its agent and environment by relative path, yet its vaults have to be listed by their `vlt_...` identifiers. The identifier exists only after the vault has been created, so sync the vault file with the Anthropic CLI's `ant apply` beforehand and copy the value recorded in `claude-lock.json`. It goes into the `vault_ids` field.

```markdown
---
# deployments/nightly.md (reference fields only)
agent: ../agents/summarizer.md
environment_id: ../environments/cloud.yaml
vault_ids: [vlt_...]
---
```